Thread marshaling is Pattern 7 among the C++/CLI wrapper patterns in the UI Integration Guide for Zoom Video SDK Windows, which ships in the partner-built Zoom plugin in Anthropic's knowledge-work-plugins GitHub repository. It covers native callbacks that occur on background threads. The handler builds a managed Bitmap from the YUV frame on the native thread, fires a managed event, and leaves the move to the UI thread to the C# consumer.

```cpp
void NativeEventHandler::onVideoFrame(YUVData* frame) {
    ManagedWrapper^ wrapper = m_managed;
    if (wrapper) {
        Bitmap^ bitmap = wrapper->ConvertYUVToBitmap(frame);
        wrapper->FireVideoFrameEvent(bitmap);
    }
}
```